**Connecting a personal account to the Microsoft 365 connector**

The Microsoft 365 connector accepts a personal Microsoft account on Free, Pro, Max and Ultra plans, and you make that choice in Claude on the web:

1. Find Microsoft 365 in the list and click "Connect."
2. Choose "Personal account."
3. Sign in with that account when prompted.

After that, the connection belongs to your Claude account and also works in Claude for iOS and Claude for Android.